Requests through a Claude Enterprise MCP tunnel can begin failing the moment someone revokes a certificate authority (CA) that a running install depends on. Service comes back only after you replace that CA or an Owner adds it back. The risk arises when a tunnel needs room for a new CA, because each tunnel accepts two CAs at most. In claude.ai that ceiling shows up as **Limit of 2 certificates reached**.